The **Readiness** page in the Claude for Government tenant admin portal shows what is blocking a tenant's organizations from using Claude, and it points to where each blocking item is resolved. It is written for tenant administrators, who use it in two situations: while setting up a deployment, and when they need to find out why users in any of the tenant's organizations are unable to use Claude.